Yuki maintains the build pipeline for a mobile game, and one automated job runs Claude Code with a token that she created using `setup-token`. Last night she signed out of her Claude account everywhere after using a hotel computer. This morning the job can no longer authenticate.

The two events are connected. Logging out of all active sessions, through Settings > Account on the web version of Claude, also signs the account out of Claude Code. That includes tokens created with `setup-token` for continuous integration (CI), the automated builds and checks that run without a person present. The logout takes effect immediately, so her pipeline's token was signed out along with her browsers and phone. Anyone whose CI depends on such a token should expect this before clicking "Log Out", and regaining access means authenticating again.